**When I start a session in Claude Managed Agents, do I hand it the model name like I would with `client.messages.create()`?**

The model belongs on the agent definition, and the session points at that agent. In the Python SDK, `client.beta.sessions.create()` receives two things here: `agent`, a reference holding the agent's ID and version, and `environment_id`, the ID of an environment.

```python
session = client.beta.sessions.create(
    agent={"type": "agent", "id": agent.id, "version": agent.version},
    environment_id=environment.id,
)
```

In this snippet, `agent` is the object returned by `client.beta.agents.create()` and `environment` is an environment you already have. The reference has three keys: `type`, set to `"agent"`, plus `id` and `version`. Claude Managed Agents is in beta.